**Questions and Answers on Claude Code Sessions, Styles and the SDK**

**What did Claude Code 1.0.85 add?**
It brought two things. The status line input began to include session cost info, and the SessionEnd hook was introduced.

**Where did the customizable status line come from?**
Version 1.0.71 added it. Users run `/statusline` to add their terminal prompt to Claude Code.

**Which hook events came before SessionEnd in this series?**
Hooks run commands at named events in Claude Code. UserPromptSubmit was added in 1.0.54, the release that also placed the current working directory in hook inputs. SessionStart, meant for new session initialization, followed in 1.0.62.

**When did the SDK get session support?**
The Claude Code SDK gained session support in 1.0.77, along with permission denial tracking.

**What else did the SDK gain around then?**
Version 1.0.59 added tool confirmation through the `canUseTool` callback and allowed specifying env for the spawned process. Version 1.0.82 added request cancellation and the `additionalDirectories` option, which searches custom paths. The SDK was later renamed: as of 2.0.0, the Claude Code SDK is the Claude Agent SDK.

**What are "Explanatory" and "Learning"?**
They are built-in educational output styles. Both were new in 1.0.81, the version that released output styles in Claude Code.